**How do I keep Safety Case files beyond the default expiry?**

*We'd like our Safety Case history to last longer than it does out of the box. Is there a supported setting?*

Yes. For Enterprise Frontier Safeguards (beta) with an Amazon S3 Case bucket, you set the value when you deploy the setup file. The name depends on your tool: `ReviewExpiryDays` in CloudFormation, `review_expiry_days` in Terraform. It covers Safety Cases, Safety Notices and your response files, which otherwise expire after 2,555 days.

The same number governs old versions. Once one of these files expires, gets replaced or is deleted, it remains as a noncurrent version for up to that many days. Transcripts of the messages follow a separate limit of up to 30 days, so copy those to other storage if you need them longer.